The recruiting team at a logistics firm wants Claude to work in the job board tabs they keep open all day. Aisha, who administers Claude Desktop on third-party (3P) from the Enterprise Admin Console, needs to find where to switch this on for everyone.

The feature is Claude in Chrome, Anthropic's extension for Google Chrome and Microsoft Edge, and its switch is on claude.ai. Aisha goes to **Organization settings**, opens the **Claude in Chrome** page, and turns on **Enable for your team**.

Her organization qualifies because, on 3P, Claude in Chrome is offered only to organizations managed from the Enterprise Admin Console. On the same page she then sets site permissions. If any device runs a Claude Desktop version before 20.24353.0, she also keeps **Allow local MCP servers** on.